Meeting.ai is a plugin listed in the Claude marketplace. Its purpose, as the listing puts it, is to "Record, read, and share your meeting notes with Claude." Those three verbs cover the plugin's scope: capturing notes from meetings, reading them, and sharing them, with Claude involved in each. The listing page carries an "Add to Claude" button for adding the plugin.